At a manufacturing company, an in-house lawyer named Tomás wants Claude Cowork to draft a research memo this afternoon. He looks for the litigation add-on that a colleague at another company mentioned and can't find it, because his administrator manages plugins and hasn't made it available yet. He wonders whether he has to wait.

Tomás can go ahead. The add-on is the Litigation Legal plugin, the suggested starting point for legal research memos in Claude Cowork, and it is optional. He can skip that step, since the research memo prompt works without it. He selects his working folder and asks Claude to research the question via Thomson Reuters, draft the memo and cite every proposition. With the plugin, he would gain drafting skills such as /brief-section-drafter, which tag each citation with its research source.